While building a role for a new engineering contractor group on Claude Enterprise, Tomás opened the role editor and found two surprises: the starting model was already filled in, and the model he had in mind wasn't selectable.

Both are expected behavior in the Models tab of the custom role editor. Under Default model, a role is set to "Organization default" until someone chooses a specific model, so a new role follows the company-wide choice. The list also lets him select only models that the role has access to. If the model Tomás wants can't be picked, the role needs access to it first. Once he selects a specific model and clicks "Save role," that model takes precedence over the organization default for members assigned to the role, provided their role is set to "Custom."